**Worked Example: A Solo Plaintiff Lawyer Sets Up litigation-legal**

Suppose a solo practitioner who mostly represents plaintiffs runs `/cold-start-interview`, the setup skill for the litigation-legal plugin in anthropics/claude-for-legal. The skill's instructions lead to the following course.

Her role puts her on the dedicated solo path. Claude asks about caseload, contingency or retainer economics, client expectations and SOL (statute of limitations) tracking, and then moves to the case-theory and brief-style sections. She does not get a compressed in-house interview, because reserves, ASC 450 and board-memo framing do not fit a solo practice.

Her side selects the calibration vocabulary. As a plaintiff lawyer she works with the terms asserting, case value, contingency and SOL cliff. A defense answer would have brought in responding, exposure, reserves where applicable and insurance tender. An answer of both or varies would have stored a default and let per-matter skills ask again. The question is asked because risk calibration, demand-letter posture, discovery stance and chronology framing differ by side, and recording her default spares downstream skills from asking every time.

Now suppose she has never articulated a risk framework. The skill calls for a socratic tone instead of a checklist, so Claude names the gap and offers two options: work through it now, or leave `[PLACEHOLDER]` and return to it later.

The result is the practice profile, built on the template at `${CLAUDE_PLUGIN_ROOT}/CLAUDE.md` and written with a dated footer to `~/.claude/plugins/config/claude-for-legal/litigation-legal/CLAUDE.md`. Any missing parent directories are created. Claude checks with her before finalizing, using the words "Here's what I captured — anything wrong?"